**I noticed a "Verified" label on the Stack Internal plugin in the Claude marketplace. I take it that means Anthropic has confirmed who the developer is. Is that right?**

Yes, that reading is correct. The label appears in the field called "Developer tier", and the Stack Internal plugin holds the Verified tier. The Claude marketplace explains the term this way: "Verified plugins come from developers whose identity Anthropic has verified." For Stack Internal, the developer in question is Stack Exchange, Inc., the company named as the plugin's maker. As worded, the definition concerns the identity of the developer, so the Verified tier tells a user that Anthropic has verified who is behind Stack Internal.